**Worked example: the path of an idea at Heidi, before and after Claude Code**

Dr. Thomas Kelly, co-founder and CEO of Heidi, told "The Claude Code guide for startups" (August 20, 2026) that Claude Code solved what he called the "broken telephone problem." Following one idea through both paths shows what he meant.

**The old path.** The person with the idea told a PM (product manager), who told a designer, who told an engineer. Kelly said the essence of the idea inevitably got lost in that chain. What shipped often did not resemble what the originator had in mind, and the process took weeks.

**The new path.** In Kelly's words, "Claude Code collapses that chain." The person who actually understands the problem can ship a PR (pull request) and bring in designers and engineers for the parts where their expertise matters. Anyone on Heidi's team, he said, can draft product components, marketing collateral or deck material from Claude Code with Heidi's design system as reference. He set a condition too: AI that touches the product must clear a much higher bar, and Claude Code helps Heidi meet it with more precision.

**The principle behind it.** Heidi illustrates the guide's first principle, "Everyone ships," which holds that agentic coding lowers the barrier to entry enough for whoever understands a problem to ship the first version of its fix. The guide says functional features can be made with Claude Code by people who are not fluent in a coding language or in using an IDE (integrated development environment).

Parahelp reported something similar. Co-founder Mads Lunau Liechti said engineers were shipping much more, and non-technical people like him were suddenly shipping UI changes and other product improvements.